A startup founder experimenting with an app-building agent wants to find the written instructions that tell it what to make and how the interface should look.

In anthropics/riv2025-long-horizon-coding-agent-demo, archived after AWS re:Invent 2025, these live in `prompts/`, a directory baked into the Docker image at build time. Its top level holds general material: a base `system_prompt.txt` for all projects, a general `DEBUGGING_GUIDE.md`, and `FRONTEND_AESTHETICS_GUIDE.md`, which covers UI design anti-patterns. Files specific to Canopy, the app the agent builds, are in `prompts/canopy/`. There `BUILD_PLAN.md` is the full app specification, called the "brief", and `EXAMPLE_TEST.txt` gives test patterns to follow. The folder has its own `DEBUGGING_GUIDE.md` with Canopy debugging tips and its own `system_prompt.txt` with Canopy prompt additions.